A real estate listing app always wants Claude to call its property-saving tool, so the developer made that call mandatory. Later she turned on reasoning with a fixed token allowance to improve how listings get categorized. The Claude API now returns a 400 `invalid_request_error`:

```text
Thinking may not be enabled when tool_choice forces tool use.
```

Her reasoning setting is extended thinking, meaning thinking type `"enabled"` with a `budget_tokens` budget. It can't be combined with forced tool use. A request forces tool use when `tool_choice` is `any` or names a specific tool, and both forms trigger this error.

The values that work with extended thinking are `auto` and `none`. Because her app still needs the tool, she should set `tool_choice` to `auto` and give up the forced call on these requests.